Before answering a rules question, a board-game helper app measures how large the prompt is so it can trim old turns. On Claude API version `2026-10-21`, that measuring call starts failing with a 400 error, although the developer assumed the new rules touched only live replies.

The Messages API breaking changes in `2026-10-21` cover three places: `POST /v1/messages`, token counting, and each request in a Message Batch created with `2026-10-21`. Three kinds of content trigger the 400 error:

- a `document` block placed directly in an `assistant` message
- a `text` block with a non-empty `citations` array in a `user` message
- any `temperature`, `top_p` or `top_k` parameter

In this app, the rulebook sat as a `document` block in an `assistant` turn. Moving it to a `user` message fixes the content for both the token count and the reply.